The nightly pipeline of a comic-book price guide submits grading-note summaries to Claude in bulk, and its next stage must not start until that work is done. At present the stage is scheduled for two hours later, on the guess that this is long enough.

A Message Batches API job usually finishes within 1 hour but can take up to 24, so a fixed delay is unreliable. The Anthropic Python SDK approach is to poll the batch:

```python
import time

while True:
    batch = client.messages.batches.retrieve(message_batch.id)
    if batch.processing_status == "ended":
        break
    print(f"Status: {batch.processing_status}, processing: {batch.request_counts.processing}")
    time.sleep(60)
```

Here `client` is an `anthropic.Anthropic()` client and `message_batch` is the object that `create` returned. The loop checks once a minute and exits when `processing_status` is `"ended"`. In the meantime, `request_counts.processing` logs how many requests are still in progress.